**What does the Gong connect form in Claude Tag ask for? I want everything in hand before I open it.**

Three fields. **Claude's access key** takes the access key that a Gong technical admin generated. **Claude's access key secret** takes the secret that came with that key. **Allowed websites** arrives preset to `api.gong.io`. Also have your company's own Gong API base URL ready, something like `us-46459.api.gong.io`, because Gong assigns one per company and you enter it under **Allowed websites** on the form's **Advanced** tab.